**Timeline: one working day on an IAM assumed role**

Claude in Amazon Bedrock (the Messages API on the `bedrock-mantle` endpoint) supports identity-federated access through IAM assumed roles. The schedule below follows Kofi, a developer whose company signs staff in with SAML.

**The week before.** An administrator creates an IAM role scoped to the team's Claude models. It has two policies. The trust policy names the company's SAML identity provider; an OIDC provider or AWS Identity Center could stand in the same place. The permissions policy grants the action `bedrock-mantle:CreateInference`, and only on the ARNs of the allowed models, here Claude Opus 4.7 and Claude Haiku 4.5.

**08:00.** Kofi authenticates through the corporate identity provider. This step always comes first.

**08:01.** He assumes the IAM role, and AWS STS issues temporary credentials.

**08:05 onward.** His requests to `/anthropic/v1/messages` are signed with those temporary credentials.

**14:00.** A colleague suggests trying Claude Opus 4.8. That model's ARN is absent from the permissions policy, so this role gives Kofi no inference permission for it. He asks the administrator to add the ARN.

**About 20:00 at the latest.** A session on this path has a maximum length of 12 hours, so a session begun in the morning cannot carry a job through the night.

**Next morning.** Kofi repeats the sequence: sign in with the identity provider, assume the role, and sign requests with the new STS credentials.